Prompt caching of tool definitions on Claude Platform works by caching stable definitions a single time and then reusing that cached prefix across thousands of requests. It depends on the definitions staying the same from one request to the next. That makes it the right choice for a tool list that is large but fixed, where it lowers what is paid for the repeated definitions on subsequent requests.